Self-hosted sandboxes, a Claude Managed Agents capability that Anthropic announced in public beta, run an agent's tools in an environment the customer configures. According to Anthropic, the customer's network policies, audit logging and security tooling apply there, and files and repositories don't leave the customer's perimeter. The customer also controls compute sizing and the runtime image for compute-heavy work.